`references/dashboard-template.md` is the dashboard template in Anthropic's claude-for-legal GitHub repository, the home of Claude for Legal's reference agents, skills and data connectors for legal workflows. It is referenced by the guardrail named "Dashboard offer". Its opening instruction is to keep dashboards simple and consistent, and the reason it gives is that "the value is speed of comprehension, not visual polish."